**Guarding an MCP tunnel against server-side request forgery**

Protection against server-side request forgery in a Claude Enterprise MCP tunnel comes from listing tight IP ranges for the servers behind the proxy. Look at the addresses of all the servers that your routes point to, and choose the smallest ranges that include them. On a Docker Compose install, write those ranges in the proxy's file, `config/mcp-proxy.yaml`, under the setting `upstream.allowed_ips`. Here the sample range includes the route's address, and you should narrow it for your network:

```yaml
routes:
  search: http://10.0.12.7:9000
upstream:
  allowed_ips:
    - 10.0.0.0/8
```